`POST /v1/agents` and `POST /v1/sessions` are the two steps of the required flow in Claude Managed Agents (beta), and they run at different frequencies. The first creates the Agent, a persisted config, and is called once. The second starts a Session and is called on every run.

```
POST /v1/agents      once: creates the persisted config
POST /v1/sessions    every run: agent: "agent_abc123"
```

The order cannot be swapped, because each session references an agent that already exists.